`_validate_test_result_modification()` in `src/security.py` enforces every test result in the archived Long-Horizon Coding Agent Demo, so that, according to the ONBOARDING.md guide, the agent cannot self-report passing tests. The agent must first run a test runner (Playwright or `backend-verify.cjs`), which writes artifacts to `screenshots/`. It must then `Read` those files, a step tracked by `track_screenshot_read()`. Only afterward can it use the Edit tool to mark the test passing in `tests.json`. An attempt made without reading the screenshot gets a deny response from the hook, with an explanation.